The dcf-model skill in Anthropic's financial-services repository allows hardcoded numbers in a Discounted Cash Flow (DCF) model in only three cases. The first is raw historical inputs. The second is assumption drivers, namely growth rates, inputs to WACC (weighted average cost of capital) and the terminal growth rate. The third is current market data, such as the share price and debt balance. Projections, margins, discount factors and other derived cells fall outside these categories and must be live Excel formulas.